**Getting the document name for a failed project document access**

To learn the name of a Claude project document after a failed access attempt, take the `claude_project_document_id` from the activity and resolve it with the Compliance API project documents endpoint. That route applies only when the ID is present on the record. The activity itself, of type `claude_project_document_access_failed` in the Claude Compliance API feed at `GET /v1/compliance/activities`, does not supply the name, because its `filename` field is deprecated and no longer filled in.